**Is there a Claude plugin that helps with setting up and shipping WordPress plugins?**

Yes. WP Repo Standard is a plugin listed in the Claude marketplace, and it covers three situations, each with its own slash command. To begin a fresh WordPress plugin from wordpress-plugin-boilerplate, run `/wp-repo-standard:new`. To bring an existing WordPress plugin or theme repository up to that boilerplate's standard, run `/wp-repo-standard:adopt`. To get a plugin through WordPress.org review, run `/wp-repo-standard:submit`. The choice depends on where the project stands: not yet started, already in a repo, or ready to be submitted to the directory.